**A mockup or something that runs?**

Dana manages a product team and needs a pricing page by Friday. Her question is whether design-focused instructions for Claude aim at a pretty concept or at code her developers can use.

Working code is the stated target of the frontend-design skill, an example set of custom instructions in Anthropic's November 19, 2025 article "How to create Skills: Key steps, limitations, and examples". Once an aesthetic direction is chosen, the skill has Claude implement it in HTML/CSS/JS, React, Vue or similar.

Four standards apply to that code. It should be production-grade and functional. It should be visually striking and memorable. It should be cohesive, with a clear aesthetic point of view. Finally, it should be meticulously refined in every detail. Dana can use the same four standards as a checklist when she reviews the page.